`--profile <name>` and `ANTHROPIC_PROFILE` both name a stored profile for the Anthropic CLI (`ant`), yet from version 2.17.0 they are not interchangeable. A request that uses the flag ignores `ANTHROPIC_API_KEY`, `ANTHROPIC_AUTH_TOKEN` and `ANTHROPIC_BASE_URL`. A request that relies on the environment variable still lets those three win. One command stands outside this rule: `ant beta:worker` ignores `--profile`.